# Code review: a script that runs Claude Code ultrareview

The submitted draft, where `1234` is a pull request on `github.com`:

```bash
# one-time: claude setup-token saves the token for us
claude setup-token

# review the PR and comment on it
claude ultrareveiw 1234 --json
```

**Comment 1: the token is not saved.** `claude setup-token` does generate a long-lived OAuth token meant for CI and scripts, but it only prints the value to the terminal. Run it separately, copy the printed token, and delete the misleading comment.

**Comment 2: the subcommand is misspelled.** With a mistyped subcommand, Claude Code suggests the closest match and exits without starting a session, in the way that `claude udpate` produces `Did you mean claude update?`. As written, no review would run.

**Comment 3: nothing gets posted.** `claude ultrareview [target]` runs ultrareview non-interactively and prints its findings to stdout. The default is `--no-post`. Putting the finished findings on the pull request takes `--post`, which applies to a `github.com` pull request target and leaves one plain comment from your GitHub account. Both `--post` and `--no-post` need Claude Code v2.1.227 or later.

**Comment 4: handle time and failure.** The timeout defaults to 45 minutes, and `--timeout <minutes>` changes it. The command exits 0 on success and 1 on failure, so the script can branch on that. Keep `--json` only when the raw payload is wanted.

Suggested revision:

```bash
if claude ultrareview 1234 --post --timeout 60; then
  echo "ultrareview succeeded"
else
  echo "ultrareview failed"
fi
```